**New to the Claude add-ins for Office. What sort of jobs can Claude do between Excel, PowerPoint and Word?**

With cross-app mode on (the "Let Claude work across files" setting in each Claude for Microsoft 365 add-in, on a paid plan), Claude reads one open file and edits another. Typical requests include:

- Taking numbers from an Excel model and placing them in a PowerPoint slide or a Word memo.
- Refreshing a PowerPoint chart with the latest Excel figures.
- Filling in a spreadsheet from the content of a presentation.
- Condensing a Word document into PowerPoint slides.
- Drafting a Word memo from the data in an Excel workbook.

Open both the file to read and the file to change first, because Claude works only on files that are currently open.